**Telling an intended history change from an accidental one**

An engineer reading logs for an agent on Claude Opus 5.5 sees that the conversation prefix differs between two requests. Opus 5.5 has preserved thinking, so the Claude API checks thinking blocks against everything sent before them, and an edit to that prefix costs the reasoning after it. A single kind of boundary is sanctioned as a legitimate place for the prefix to change, and the logs should label it by name. That boundary is compaction, the step that summarizes older history.